**I've been defining plain MCP resources for a while. Is a template definition the same thing, and should I always put a `mimeType` on it?**

It is similar, but don't always set `mimeType`. In the Model Context Protocol (MCP) specification version 2026-07-28, a resource template, which describes a family of parameterized resources, includes `name` and `uriTemplate`. The latter is an RFC 6570 URI template, such as `file:///{path}`, used to construct resource URIs, and it takes the place of a plain resource's `uri`. The optional fields are `title`, `description`, `icons`, `mimeType` and `annotations`. A template's `mimeType` is included only if all resources matching the template have the same type, so omit it when the matches differ in type.